# Organization settings from the Enterprise Admin Console in Claude Code 2.1.336

An organization managed in Anthropic's Enterprise Admin Console can define settings centrally, and Claude Code applies them for that organization. Version 2.1.336, released December 3, 2026, widened what those settings cover and changed how they take effect.

**Two more kinds of setting.** Hooks and a status line joined the settings that Claude Code takes from the console. The change was not limited to new entries: hooks that an admin had saved in the console before the release were applied as well, so an admin upgrading a team had reason to look over what was already stored there.

**Provider connections.** Console organizations gained a base URL option on connections to four providers: Amazon Bedrock, Mantle, Google Cloud's Agent Platform and Microsoft Foundry. One case received a new default. A Bedrock connection in AWS GovCloud that has no base URL was switched to the FIPS endpoints, in console-managed organizations.

**A managed setting that leaves other credentials usable.** The release introduced `allowedAdminConsoleOrgUUIDs`. After sign-in, it applies a console organization's settings. Its difference from `forceLoginOrgUUID` lies in credentials: with `allowedAdminConsoleOrgUUIDs`, API keys and tokens remain allowed.

**What sign-in does in VS Code.** Once a user signs in to a console organization, the chats open in the VS Code extension restart. From 2.1.336 that restart stopped waiting for background tasks to finish, and a notice lists by name the tasks that were stopped. A developer with a long background job running in a chat can let it finish before signing in.

Running `claude --version` shows whether an installation has reached 2.1.336.